The marketing-claims-review skill in Anthropic's claude-for-legal product-legal plugin takes a company's own standards from the `## Marketing claims` section of this configuration file:

```
~/.claude/plugins/config/claude-for-legal/product-legal/CLAUDE.md
```

It reads three things there. The first is the comparative claims policy, which is allowed with substantiation, discouraged or never. The second is the substantiation standard, meaning what is required before a claim ships. The third is the list of common rejected claims, so the review can learn from history.